A newsroom tool extracts answers from thousands of published charts, and its developer needs the cost per chart down to pennies. She assumes the frontier-tier model on its cheapest setting must be the best bargain.

The choices to compare are the model and the effort level, which trades cost for intelligence. On the Chartography chart-reading benchmark, which Anthropic ran on Claude Managed Agents, the results at `low` effort were 68.7 for about $0.03 USD a chart from Claude Opus 5.5, 62.5 for $0.15 USD from Claude Fable 5.1, and 49 for $0.16 USD from Claude Opus 5. Those prices assume the agent's shared prompt and tools are read from the cache. Claude Opus 5.5 at `low` is the configuration to try first for bulk work. If accuracy matters more, Claude Fable 5.1 alone at `high`, its default, averaged 80.0.